An AWS deployment and a Google Cloud deployment can share the same instructions: Claude Platform on AWS and Claude Models on Google Cloud (Anthropic managed) each follow "Setup on other platforms". Their neighbors don't. Amazon Bedrock comes with a dedicated guide, and the Google managed version of Claude Models on Google Cloud has separate Google Cloud steps. The main steps are written for Claude Platform. All of these prepare a company to offer its customers Enterprise Frontier Safeguards (EFS), which is in beta and keeps safety data in a bucket that the company or customer holds.